Turn-scoped system messages, identified by `clear_at`, are system messages whose scope is a turn. All five platforms offer them in beta: the Claude API, Claude Platform on AWS, Amazon Bedrock, Vertex AI and Microsoft Foundry. Requests need `mid-conversation-system-clear-at-2026-08-21`; on Bedrock and Vertex AI that value is passed as a beta. The supported models are those that accept mid-conversation system messages (system messages sent partway through a conversation), for example Claude Opus 5.5, Fable 5.2 and Sonnet 5.6. Claude Sonnet 5 is outside that list.